An integration test for a sports league's fixture generator fails now and then. It waits for the Claude agent to finish, immediately looks for the schedule file, finds nothing and reports a failure, although a manual check moments later shows the file.

This is expected timing in Claude Managed Agents (beta). Files that the agent wrote to `/mnt/session/outputs/` can take a few seconds to be listed after the session goes idle, so a client should retry the listing when an expected file is missing. In the C# SDK:

```csharp
bool found = false;
for (int attempt = 0; attempt < 5 && !found; attempt++)
{
    if (attempt > 0) await Task.Delay(TimeSpan.FromSeconds(2));
    var files = await client.Beta.Files.List(new() { ScopeID = session.ID, Betas = ["managed-agents-2026-04-01"] });
    await foreach (var file in files.Paginate())
        if (file.Filename == "fixtures.csv") found = true;
}
```

The attempt count and the delay are this test's own choices. The `Betas` value is required whenever `ScopeID` is set.